Kwame teaches a programming course and is preparing a helper that checks student projects against his style rules. Some projects will be spotless, some will break rules on nearly every line, and a few of his rules can be read two ways.

The validation agent template in `system-prompt-design.md`, a reference in Anthropic's plugin-dev toolkit for Claude Code plugins, has an instruction for each of these:

```markdown
**Edge Cases:**
- No violations: Confirm validation passed
- Too many violations: Group by type, show top 20
- Ambiguous rules: Document uncertainty, request clarification
```

With a spotless project, the agent is told to confirm that validation passed. A messy one gets its violations grouped by type, with the top 20 shown. When a rule is ambiguous, the agent is to document the uncertainty and request clarification. The figure of 20 belongs to this template; the guide's analysis agent template prioritizes the top 10 issues.